**Comparison: the cost tools and the monitoring tools of the MuleSoft MCP server**

MuleSoft's listing in the Claude marketplace names four key features for its MCP (Model Context Protocol) server: Scan, Discover, Govern and Monitor. The last of these, Monitor, tracks traffic, cost and performance across every service in a consolidated view, according to the listing. Two families of listed tools have names that match that feature, one prefixed `fetch_cost_` and one prefixed `fetch_monitoring_`.

| | Cost family | Monitoring family |
|---|---|---|
| Number of listed tools | Four | Three |
| Overview tool | `fetch_cost_overview` | `fetch_monitoring_overview` |
| Instance tool | `fetch_cost_instances` | `fetch_monitoring_instance` |
| Time-series tool | `fetch_cost_instance_timeseries` | None listed |
| Drill-down tool | None listed | `fetch_monitoring_drill_down` |
| Recommendations tool | `fetch_cost_optimization_recommendations` | None listed |

Both families begin every name with `fetch`, and each has an overview tool and an instance tool. The spelling of the instance tools differs: the cost tool uses the plural "instances," while the monitoring tool uses the singular "instance."

Past those shared entries, the two sets diverge. Only the cost family includes a time-series tool and a tool whose name refers to optimization recommendations. Only the monitoring family includes a drill-down tool.

Cost is one of the three things that the MuleSoft listing says Monitor tracks, alongside traffic and performance. The listing presents the tools as names without descriptions, so the pairings in the table rest on the wording of those names rather than on documented behavior.